The system prompt has a role to play when a Claude API request uses the tool search tool, which loads tool definitions only after Claude searches for them. Add a section that describes the categories of tools on offer, for example: "You can search for tools to interact with Slack, GitHub, and Jira." Afterwards, monitor which tools Claude actually discovers and use those observations to refine the tool descriptions.